**`client.files.download()` and `client.files.retrieve_metadata()`**

`client.files.download(file_id)` retrieves a file that a Claude Skill generated, and `client.files.retrieve_metadata(file_id)` returns information about it. Both take the `file_id` that Skills return for the files they create. The CLAUDE.md of the Skills cookbook in anthropics/claude-cookbooks says that the download method is generally available in Anthropic SDK 2.x and that `client.beta.files` still works. It marks `client.files.content(file_id)` as wrong.

```python
# ❌ Wrong
content = client.files.content(file_id)

# ✅ Correct
content = client.files.download(file_id)
```